Damiano Bolzoni is co-founder and CTO of Kai, a cybersecurity startup that uses Claude as the analysis layer of its platform. In Kai's case study on claude.com, he set human capacity against the size of enterprise backlogs: "A skilled security analyst can thoroughly investigate 10 to 20 vulnerabilities per day. Our customers were sitting on millions of findings."